An engineer spends his afternoons testing prompts in Anthropic's Workbench. His team has agreed to stop sending feedback to Anthropic from there, and he volunteers to make the change so that nobody has to remember the rule. He searches the settings but cannot get to a privacy page.

Feedback in the Workbench is disabled under Settings -> Privacy, and that location is available only to Org Admins. If he does not hold that role, he needs to ask an Org Admin in his organization to navigate to Settings -> Privacy and disable feedback there.

He should not confuse this with the path for Claude Team and Enterprise plans. On those plans, a Primary Owner or Owner disables thumbs up/down feedback with the Rate chats setting, found under Organization settings > Data and Privacy.